**Register, test, then commit: ordering CMEK work on Claude Platform**

The irreversible action, attaching the key to a workspace, comes last when you bring an Azure Key Vault key to Claude Platform as a customer-managed encryption key (CMEK). Ahead of it, you go to the Data retention page's **Encryption keys**, use **Add key** to give a **Display name** and pick **Azure Key Vault**, press **Continue**, submit the details with **Add**, and run **Verify**. This happens in the Claude Console, or through a script that uses the Admin API.